**Q: I'm new to privacy monitoring and setting up Anthropic's regulatory-legal plugin. Which commentary feeds are worth following without drowning in noise?**

The reg-feed-watcher skill's source catalog, in the claude-for-legal repository, rates the IAPP Daily Dashboard as the highest signal-to-noise secondary source for privacy teams. It is a curated RSS feed of global privacy and AI governance news at `https://iapp.org/rss/daily-dashboard/`. No authentication is needed, although some items are paywalled. The catalog also lists the Future of Privacy Forum, whose WordPress RSS feed at `https://fpf.org/feed/` carries privacy commentary, state law trackers and reports. Both are secondary sources, meaning commentators rather than regulators, so their items count as leads to confirm with the regulator. The catalog's URLs were verified as of May 2026.